**Q: I thought receiving events from an MCP server always meant keeping a connection open or polling constantly. Neither works well with the remote server we use. Are we stuck?**

No, there is a third mode. The Model Context Protocol (MCP) Events extension (SEP-3415, created 2026-10-05, status Final) defines webhook delivery for this case: remote MCP servers where a long-lived push connection or frequent polling is impractical.

With webhooks, your client gives the server an `https` callback URL by calling `events/subscribe`, and the server POSTs events to that URL as they occur.

Check availability first. Delivery modes (poll, push and webhook) are advertised per event type and none is mandatory, so call `events/list` to see whether the event type you want supports webhook delivery.